On call for a flower-delivery marketplace, an engineer is asked to turn up logging on the component that forwards requests to the company's MCP servers. She has never touched it and needs to know where its settings live.

The component is the MCP tunnel proxy, part of MCP tunnels on Claude Platform (research preview), and the answer depends on how it was deployed:

- **Compose:** the proxy reads the file `/etc/mcp-gateway/config.yaml`.
- **Helm:** the proxy reads a rendered ConfigMap, which is populated from `gateway.config.*`.

Her first step is to find out which of the two the marketplace runs. In a Compose deployment she sets `log_level` to `debug` in that YAML file. In a Helm deployment she sets the field under `gateway.config.*`, since those values are what fill the ConfigMap.